The `${CLAUDE_PLUGIN_ROOT}/providers/` directory in Anthropic's Claude for Financial Advisors plugin is where the alts-brief skill sends Claude before an inline read, meaning a platform read that Claude finishes itself when a subagent dispatch has not delivered it. Before its first call, Claude is told to list that directory. If it holds a folder named for the platform, Claude reads every file in it and follows it for the whole read. A provider file takes precedence over the skill's rules on question wording, the number of calls a conversation takes, and a reply an answer needs. It never changes which household is read.